**How can I tell who approved or denied a connector request? We rotate Admin API keys, and sometimes the field comes back null.**

Read `resolved_by` on the Connector Request, in the beta Connectors API for Claude Enterprise. It names who made the decision that `status` reports, in one of two forms. An `api_actor` is an Admin API key, identified by `api_key_id` (prefixed `apikey_`), and it is named even after the key is deleted, so rotation doesn't erase it. A `user_actor` is an owner who decided in claude.ai, with `user_id`, `name` and `email_address`.

Null has several causes: the request is still `pending`, the deciding owner has left the organization or deleted their account, or Anthropic enabled the connector.